Marta runs a two-person game studio and closes her laptop every night. She wants a ranked list of yesterday's crashes each weekday morning and wonders which machine has to stay on to produce it.

None of hers does. In Claude Managed Agents, a deployment bundles four things with a cron schedule: the agent, the environment, the vault holding its credentials, and the initial user message. When the schedule fires, a session starts itself on Anthropic infrastructure. The deployment takes the place of the whole host process that she would otherwise keep running.

The Sentry triage quickstart in Anthropic's claude-quickstarts repository works this way. After `deploy.py` has run, nothing runs on Marta's machine. The quickstart's schedule is `0 9 * * 1-5`, and each session writes `TRIAGE_REPORT.md` to `/mnt/session/outputs/`.